**I keep seeing the names `bash_code_execution` and `text_editor_code_execution` after enabling code execution on the Claude API. I never declared those. Where do they come from?**

They come with the code execution tool. Once your `tools` array contains the declaration below, Claude automatically gains access to both:

```json
{
  "type": "code_execution_20260120",
  "name": "code_execution"
}
```

`bash_code_execution` runs shell commands, and `text_editor_code_execution` creates, views and edits files. Both work in the tool's sandboxed container on Anthropic's infrastructure, so your application executes nothing for them. In responses, code execution output appears in `bash_code_execution_tool_result` blocks, where `return_code` indicates success or failure, and file operation results appear in `text_editor_code_execution_tool_result` blocks.